# Case Study: One `block_binding` Object Across a Multi-Model Support Desk

A support application on the Claude Messages API triaged tickets on Claude Sonnet 5.5, escalated hard ones to Claude Fable 5.2, and sent some follow-ups to an older model without preserved thinking. Preserved thinking is the check that a replayed `thinking` block still matches the conversation that produced it. The team wanted every request in a test slice to carry the beta header `anthropic-beta: thinking-binding-controls-2026-08-01` and this setting:

```json
"thinking": {"type": "adaptive", "block_binding": {"prefix_mismatch_behavior": "drop_block"}}
```

The object can stay in place across a model switch provided that every model in the route accepts it with the `thinking` type being sent. The team therefore reviewed each leg by its type.

**Triage, Claude Sonnet 5.5.** Production used `"between_tools"`, which rejects `block_binding`. The captured requests were replayed as `adaptive`, a substitution that leaves the check's verdict unchanged.

**Escalation, Claude Fable 5.2.** A developer proposed `enabled`, which is a 400 on Claude Fable 5.2. On models that run the check, `adaptive` is the type to combine with `block_binding`. The escalation code sent no `thinking` key at all, and Claude Fable 5.2 already runs adaptive in that case, so naming the type explicitly matched production.

**Follow-ups, older model.** On a model without preserved thinking, `block_binding` is a no-op. It still reports drops from the model check, the separate test of whether the current model can read a block, so the object was worth keeping.

**A short labeling call with thinking `"disabled"`.** This was the one place where the object could not travel as written, since `block_binding` with `"disabled"` thinking is a 400 on every model.